**Does auto mode in Claude Code just approve everything?**

*I'm tired of permission prompts, but I've avoided auto mode because it sounds like nobody checks anything.*

Actions do get checked. Auto mode is a permission mode in which a classifier model reviews actions instead of you, which lets Claude Code run most of them without asking.

The classifier looks for three things: scope escalation, untrusted infrastructure, and prompt injection. It blocks the actions that it judges risky.

Your own rules keep their force as well. When an action matches one of your explicit ask rules, Claude Code still asks you before taking it, even in auto mode. Expect far fewer prompts, then, but not necessarily none.